**Q: Guiding principles for Claude Duet?**

Anthropic names three principles that it built Claude Duet, its proactive agent, on in order to guide the agent's behavior:

1. **Discretion.** Your information, along with what other people share in your connected apps, is handled with discretion. A new classifier, an automated check, reviews the messages Claude Duet drafts before they go out.
2. **Control.** You stay in control of what it does on your behalf.
3. **Credentials kept from view.** Claude Duet is designed not to see the passwords you enter in its sign-in form, your browser cookies, or the sign-in tokens for your connected apps.